**Telling the cluster that only `v1beta1` remains**

Once all Agent Sandbox objects have been stored as `v1beta1` (step 4), the cluster's record has to say so, or later GKE versions turn down new sandboxes. Kubernetes accepts the record without checking, and anything overlooked becomes unreadable and undeletable when `v1alpha1` goes away. Step 5 of the self-hosted Claude Managed Agents move sets `storedVersions` on four CRDs, a single time for the cluster:

```bash
kubectl patch crd sandboxes.agents.x-k8s.io --subresource=status \
  --type=merge -p '{"status":{"storedVersions":["v1beta1"]}}'
kubectl patch crd sandboxclaims.extensions.agents.x-k8s.io --subresource=status \
  --type=merge -p '{"status":{"storedVersions":["v1beta1"]}}'
kubectl patch crd sandboxtemplates.extensions.agents.x-k8s.io --subresource=status \
  --type=merge -p '{"status":{"storedVersions":["v1beta1"]}}'
kubectl patch crd sandboxwarmpools.extensions.agents.x-k8s.io --subresource=status \
  --type=merge -p '{"status":{"storedVersions":["v1beta1"]}}'
```